A coworker who never received a link can still open a Claude artifact (a doc, deck, dashboard or other piece Claude built on its own page) if it was shared with the whole organization. Team and Enterprise plans offer that setting, sharing with everyone in your organization. Because its reach goes beyond the people you sent it to, review the contents first. For a small audience, skip the organization-wide option and use Share to invite just the individuals who should see it.